A cinema chain runs one showtime-planning agent server per region, all behind a single model gateway. To tell regions apart, a developer wrote gateway code that overwrites a field in each request body according to the caller's network address.

Self-hosted Claude Managed Agents has a setting that does this at the server. By default, the server can send the label `cma-server` as `metadata.user_id` in the body of model calls, and the label is the same on every server. Setting `inference.metadata.user_id` sends an identifier that you choose instead, so each regional server can carry its own value, such as `north-region`.

The setting applies only where the server sends the field: calls to the Claude API, Microsoft Foundry, and gateways that accept the same requests as the Claude API. Calls to Amazon Bedrock, Claude Models on Google Cloud (Google managed), and gateways with another request format never include `metadata.user_id`.